# Decision guide: will my structured outputs request run on a model later than Claude 5.5?

Structured outputs in the Claude API, which constrain a response to a JSON schema, behave differently on two groups of models. The earlier group is Claude Mythos Preview plus every model with a version number of 5.5 or lower, such as Claude Fable 5.2. The other group is the later models. If your application sends a schema to an earlier model today, these questions tell you whether the request can cross over.

**Does `model` name a later model?** If so, the request moves to that later model.

**Does a `fallbacks` entry name a later model?** `fallbacks` configures server-side fallback, and naming the later model in one of its entries is the only other route across.

**Do you use a model alias?** An alias does not carry a request with a schema from an earlier model to a later one.

**Do you set `fallbacks: "default"`?** That setting does not move the request either.

The answer determines which guidance fits your application. If neither `model` nor a `fallbacks` entry names a later model, the Streaming structured outputs page does not describe your requests, because it covers only models later than Claude 5.5. The note on citations with web search in the main Structured outputs page has the same restriction. In Structured outputs schema rules, both the order of properties under "Property ordering" and "Schema compilation" are also about later models alone, although the 429 error there can occur on any model.